A Go backend for a fleet-maintenance dashboard stops building after its Claude SDK upgrade, with errors on enum types that each had one constant. Oddly, a similar enum in the bash tool's settings still resolves.

The dividing line is whether the field is required. In Go SDK v2 (Claude API version `2026-10-21`), a required field with one possible value takes its type from the `shared/constant` package, as `TextBlockParam.Type` already did. Enum types such as `BetaManagedAgentsTextBlockType`, with its constant `BetaManagedAgentsTextBlockTypeText`, are gone. An optional field like `BetaManagedAgentsBashToolConfigParams.Type` retains its enum.

To find the affected code, look at the `Type` field of structs under `client.Beta`, where nearly all of these changes sit: Agents, Deployments, Deployment Runs, Dreams, Environments, Memory Stores, Sessions, User Profiles, and Vaults. The JSON sent and read for these fields stays the same.